**I assumed every hillclimb metric is normalized to 0–1 and shown as an average. Correct?**

No, both the display and the default range depend on `kind`. In the `hillclimb/v2` schema for hillclimb eval reports, a `"binary"` metric is rendered as a percentage with counts, % (n/N), and its `scale` defaults to 1. A `"float"` metric is rendered as mean±sd, and its `scale` defaults to 10. `scale` is the upper bound of the raw score range.

```json
{
  "metrics": [
    { "id": "passed", "kind": "binary" },
    { "id": "overlap", "kind": "float", "scale": 1 }
  ]
}
```

A float that tops out at 1, like `overlap` here, needs `scale` set explicitly, since the default of 10 would otherwise apply.